**My Admin API key has `read:plugins`. I figured `organization_id` would let me look at another organization's Plugin settings, but I get 404.**

That key cannot switch organizations. On List Plugin Installation Settings (`GET /v1/organizations/plugins/{plugin_id}/installation_settings`) in the Plugins API for Claude Enterprise, only a `read:org_audit` or `read:compliance_org_data` key created for all of a parent organization's linked organizations can name a child organization in the `organization_id` query parameter. Any other key, yours included, may pass only its own organization's ID there, and a different organization returns 404. Although `organization_id` is generally optional, there is one exception: a key with no organization of its own must always pass it.